A neighborhood association app summarizes filings in a zoning dispute for residents, most of whom have never read a court document. The developer uses Claude for the summaries and wants to check two things before launch: that residents can follow the text, and that neither side of the dispute is favored.

Both concerns match suggested success criteria for legal summarization with Claude. Readability means that the text is clear and easy to understand. When the audience is not made up of legal experts, the summary should leave out legal jargon that could confuse them. Bias and fairness means that the summary gives an unbiased and fair depiction of the legal arguments and positions. The developer adds both to the review checklist, asking testers to flag confusing terms and any lopsided treatment of the two sides.